Description, in the 4D Framework for AI Fluency, is the competency of communicating clearly what you need and how you want AI to approach it. Claude Academy's AI Fluency for Builders course applies it to builders' questions about how to communicate requirements and intent clearly. Description is paired with Discernment in the framework's inner loop, the part that guides daily AI interactions.